**Model choice can change conversation retention**

Which model an application calls can affect whether its prompts and Claude's outputs are kept. The Claude API default is that Anthropic does not retain this conversation content. For one group of models, a 30-day retention period is required instead, and an organization avoids it only if it qualifies to use those models with zero data retention. Anthropic calls that group Covered Models.